To cut down on round trips, a developer at a solar installer wants all 2,500 staff records from the company's Claude Enterprise (claude.ai) organization in one response, and plans to bracket the range with both a starting ID and an ending ID.

The Admin API allows neither. On member and invite lists (`GET /v1/organizations/users` and `GET /v1/organizations/invites`), `limit` is 20 when omitted and can be 1,000 at most, so 2,500 members take at least three requests. A single request may include `before_id` or `after_id`, never both.

Every response contains a `data` array of records along with `has_more`, `first_id` and `last_id`. The developer sets `limit` to 1,000, passes each response's `last_id` as the next request's `after_id`, and stops once `has_more` is `false`. These `GET` calls need an Enterprise Admin API key with the `read:members` scope, or one with the read-only `read:org_audit` scope.